Seeing `api_key_scope_missing` from the Claude Tag API means that the key doesn't hold the scope the endpoint requires. The API is in beta for Claude Enterprise organizations only, and this access error has status `403`. Its message names both scopes:

```text
the API key lacks the scope this request needs: `read:claude_tag` for a read, `write:claude_tag` for a change
```

Resolve it by switching to a key that has the Claude Tag scope the request calls for.